**My Python stream handler for Claude lumps everything reasoning-related under `thinking`. Does `redacted_thinking` need its own branch?**

Give it one. `redacted_thinking` is a separate content block type from `thinking`, and the Claude Cookbook's streaming handler for extended thinking on Claude Sonnet 5.5 treats it separately. The handler records the block type from `event.content_block.type` when `content_block_start` arrives. At `content_block_stop`, a `thinking` block gets a line with its character count, while a `redacted_thinking` block gets only a "[Redacted thinking block]" notice and no reasoning text. This Anthropic Python SDK code runs inside the `for event in stream:` loop, where `current_content` is the text accumulated for the block:

```python
if event.type == "content_block_start":
    current_block_type = event.content_block.type
elif event.type == "content_block_stop":
    if current_block_type == "thinking":
        print(f"\n[Completed thinking block, {len(current_content)} characters]")
    elif current_block_type == "redacted_thinking":
        print("\n[Redacted thinking block]")
```